**Q: I'm new to Office manifests. What exactly do I edit to get `gateway_token` out of the query string for Claude for Excel?**

Move the token from the part of the URL after `?` to the fragment after `#`. In a Claude for M365 add-in manifest, the change looks like this:

```text
before: https://pivot.claude.ai/?gateway_url=https://ai-gateway.example.com/v1&amp;gateway_token=sk-gw-xxxxx&amp;m=excel3p-1.0.0.1
after:  https://pivot.claude.ai/?gateway_url=https://ai-gateway.example.com/v1&amp;m=excel3p-1.0.0.1#gateway_token=sk-gw-xxxxx
```

Notice that `gateway_url` and `m` remain in the query string, and only the credential moves. Make the edit in two places: `SourceLocation` and the `Taskpane.Url` resource. Because the manifest is XML, keep every `&` written as `&amp;`. Before you redeploy from the Microsoft 365 admin center, raise the number in the `<Version>` element, or Office can keep using the old manifest.